**Does every change to an accepted MCP extension go back to the Core Maintainers, and do we have to wait for a protocol release to ship it?**

Neither is required. SEP-2133, the Final-status Model Context Protocol proposal created 2025-01-21, allows an accepted extension to be iterated on without further Core Maintainer review. The maintainers of the extension repository review and accept changes, and they SHOULD coordinate those changes through the relevant working group or groups.

Since extensions are independent of the core protocol, updates can be deployed at any time. The firm constraint is that changes MUST account for backwards compatibility in their design. For anything altered after SEP-2133 was finalized, rely on the current MCP specification and its changelog.